**Q: Should I pull Anthropic's application ID out of AWS as soon as our own Entra app is in the Bedrock trust policy? I assumed sooner was safer for Claude for M365.**

Wait until the regenerated manifests, the ones with `graph_client_id` set to your application ID, have reached your users. Then remove Anthropic's application ID from two places: the identity provider's client ID list and the Bedrock role's trust policy.

Expect some sign-outs afterward. The add-in logs out any user whose connection still renews through Anthropic's application, at that connection's next renewal, and the user then signs in again through your application. Logging out deletes saved Claude for Outlook conversations and writing style. Don't skip the removal, because the role is limited only when every application ID in its trust policy requires assignment.